**Q: When the initiating-coverage skill looks back at a company's past numbers, what is it meant to discuss?**

The backward-looking part is called Historical Financial Analysis, and it runs 1,200-1,800 words. Task 5 (Report Assembly) of the initiating-coverage skill, part of the equity-research plugin in Anthropic's anthropics/financial-services repository, lists five topics for it:

- Revenue trends and drivers
- Margin evolution
- Cash flow analysis
- Key metrics trajectory
- Historical context

It opens the Financial Analysis block on pages 18-30 of the report, ahead of the Projection Assumptions and the Scenario Analysis.